**With the Video Merger plugin, the combined video just gets handed over as a one-off download and isn't kept anywhere, right?**

No, it is kept. Video Merger, the Claude marketplace plugin that joins 2 to 10 videos from a MegaScenes library into one MP4, saves the merged result back to that same MegaScenes library. It also provides a download link for the file. After a merge you therefore have two things: the new MP4 stored in your library, where the original videos came from, and a link for downloading a copy of it.